A podcast-production app keeps getting a 400 error when it tries to change an agent's tools. The developer has checked that the conversation is waiting for input and has even interrupted it for good measure, yet the request still fails.

In Claude Managed Agents (beta), the `idle` status is necessary for updating a session's agent but isn't always enough. While a workflow run is open, whether running or paused, the update returns a 400 error even on an `idle` session. A `user.interrupt` event doesn't end a run, which explains why his interrupt changed nothing.

He can clear the block in one of two ways. He can send a `user.message` event that asks the agent to stop its runs, or he can wait until every run has ended. Once no run is open and the session is `idle`, he can send the `tools` or `mcp_servers` update again.